**How to stop guessing whether a resumed Claude reply needs a space**

After a streamed Messages API reply breaks off, an app may not know whether its saved text stops mid-word or between words. Making the text end on a complete word removes that doubt. The space then goes back in during the join, except when the continuation begins with whitespace or punctuation. Trimming the final word of the saved text before asking Claude to continue achieves this. It depends on the language separating its words with spaces, and the resume method itself is limited to text replies from Claude 4.6 and later models.